The code for a retailer's returns agent is finished, and launch is a week away. The quality assurance tester assigned to it worries about how it holds up when someone deliberately tries to break it or keeps pushing after a refusal.

For this stage, the DataRobot Agent Skills plugin in the Claude marketplace includes `datarobot-agent-assist-simulate`. The skill is for a user who wants to adversarially test, evaluate, or harden an implemented AI agent before deployment. Adversarial testing means probing the agent as an opponent would. Two conditions in that description match the tester's case: the agent is already implemented, and it has not yet been deployed.

The description says the skill also applies when a user mentions terms including swarm simulation, attack testing, persistence testing, or evaluation criteria. The tester could ask for attack testing and persistence testing on the returns agent, measured against her evaluation criteria.